**Q: Mean or median when I report latency gains from showing Claude elapsed time? Surely they tell the same story.**

They can disagree, so check both. Anthropic ran Claude Opus 5.5 as a single agent on 70 research-level physics problems on September 24, 2026, with and without a "time matters" sentence and an elapsed-time clock in the `user` messages. Average time fell 14%, while the typical problem (the median of per-problem ratios) took 7% less time. The whole average saving came from one problem, where the agent without the changes ran code for about half an hour per attempt. With that problem removed, average time was about the same either way. Look at your per-task timings before crediting the clock, because a few very long runs can produce the entire drop in a mean.